# The User and Meeting Creation Chain in the Zoom Plugin

The Zoom plugin, found under `partner-built/zoom-plugin` in the anthropics/knowledge-work-plugins GitHub repository, is a Claude plugin for planning, building and debugging Zoom integrations. One of its use-case guides, "User and Meeting Creation Chain", describes a common provisioning pattern: a new Zoom user is created through the REST API, the integration waits for that user to be activated, and a meeting is then created for the user. The guide notes that the pattern requires an understanding of user states and proper sequencing.

Two of the plugin's skills take part. The zoom-rest-api skill is used twice, first to create the user account and second to create the meeting. The webhooks skill is optional and serves to receive the user activation event.

The chain has three stages.

1. **User creation.** A call to `POST /users` carries an action, which is one of `create`, `autoCreate`, `custCreate` or `ssoCreate`. The response returns `user_id` and `status`.
2. **Activation.** The guide offers three ways to deal with this stage. The integration can poll `GET /users/{userId}` until the status is `"active"`, it can listen for the `user.activated` webhook, or it can use the `autoCreate` action, which auto-activates the user.
3. **Meeting creation.** A call to `POST /users/{userId}/meetings` schedules the meeting for the user and returns `meeting_id`, `join_url` and `start_url`.

The stages are linked by the user's identifier: the first call produces it, and the paths of both the polling call and the meeting call contain it as `{userId}`.